**Still learning how agent messages are laid out. If my app has a notice for Claude Sonnet 5.5 and the user also typed something mid-task, who goes first?**

The tool results come first, the user second, and your notice last:

1. The `tool_result` blocks, in a user message.
2. The user's words, as a text block in that same user message after the last `tool_result`.
3. The harness notice, such as a reminder to give an update, in a separate mid-conversation system message.

Never put the notice and the user's words in one block. This layout helps avoid a misread in which Claude Sonnet 5.5, trained to resist prompt injection, treats a real user message as injected text and ignores it or asks for confirmation.